**Which log to open for a Microsoft 365 connector problem**

Troubleshooting the local Microsoft 365 connector starts in the logs directory of Claude Desktop on 3P, which is `%LOCALAPPDATA%\Claude-3p\logs\` on Windows, `~/Library/Logs/Claude-3p/` on macOS, and `~/.config/Claude-3p/logs/` on Linux. Messages about how the configuration was parsed, or about the connection lifecycle, are in `main.log`. For a failed sign-in or an error from Microsoft Graph, open the connector's own file, `mcp-server-office365-builtin.log`.